A field-service trainer named Dmitri is packaging his repair knowledge into a Claude Cowork plugin. He has a short core procedure, many pages of detailed parts tables, and a few worked repair cases, and he does not know whether to pour everything into one file.

Anthropic's create-cowork-plugin skill, found in the knowledge-work-plugins repository on GitHub, recommends progressive disclosure for skills, which means layering content by level of detail. Core knowledge goes in `SKILL.md`, the main file of each skill. Detailed reference material goes in `references/`, and working examples go in `examples/`. The skill's implementation guidelines also call for a lean `SKILL.md` body of under 3,000 words. Dmitri's material would be arranged like this:

```
skills/
└── skill-name/
    ├── SKILL.md
    ├── references/
    └── examples/
```

His procedure belongs in `SKILL.md`, the parts tables in `references/`, and the repair cases in `examples/`.